Claude Haiku 5.5 (`claude-haiku-5-5`) may return thinking blocks ahead of the `tool_use` block, which is the content block that holds a tool call. The first item in `response.content` is therefore not guaranteed to be the call. Code should read content blocks by their type instead of by position. With the Anthropic Python SDK, where `response` is the result of `client.messages.create`:

```python
for block in response.content:
    if block.type == "tool_use":
        print(block)
```